**The error `$.ui is used as a value`**

Shortening code in a Claude Code mod with `const ui = $.ui` makes `claude plugin validate` fail with `$.ui is used as a value`. Destructuring, or indexing by a computed name, is disallowed too, for the namespaces and for the object that holds them. Claude Code (v2.1.287 or later for mods) locates a mod's API calls by static analysis of the source, which needs the complete three-part form of object, namespace and method, as in `$.store.get('notes')`. That object, `$`, is the mods API.